**Identifying which billing detail changed**

*`billing_detail_updated`: how do I know if it was the address or the tax info?*

Read the property named `field`. In the Claude API's compliance activity feed (`GET /v1/compliance/activities`), a `billing_detail_updated` activity records a change to one of the organization's billing details, and `field` names which one. It has eight possible values: `billing_address`, `currency`, `invoice_emails`, `legal_name`, `payment_terms`, `purchase_order`, `tax_ids` and `unspecified`. An address change therefore shows `billing_address`, and a change to tax identifiers shows `tax_ids`. The activity does not include the value itself. Its `action` property says what the member did to that detail, such as `set` or `removed`.